After an acquisition, a sports-statistics company runs Google Kubernetes Engine (GKE) clusters in two Google Cloud projects. The match-recap writer lives in `my-project`, and the team wants Claude API access granted only to tokens that come from that project's nodes.

The recap pods use GKE with Workload Identity to get Google-signed identity tokens. Anthropic's Workload Identity Federation (WIF) exchanges those tokens for short-lived Claude API access tokens when they satisfy a federation rule. To limit the rule to one project's nodes, the team adds a `condition` to the rule's `match` block with this expression:

```text
claims.google.compute_engine.project_id == "my-project"
```

The project condition applies to identity tokens requested with `format=full`, so the pods' metadata server request includes that parameter. It sits alongside the rule's other checks: the exact numeric ID in `claims.sub`, the service account address in `claims.email`, and the pinned `audience`.